# Memory Versions and Redaction in the Claude API

A memory store in the Claude API holds memories and keeps a history for each of them. The unit of that history is the memory version. One version records one change to a memory, along with who made that change. In the beta API, a version is represented by a `BetaManagedAgentsMemoryVersion` object.

The history grows by addition. Whenever a memory changes, exactly one new version is added. A memory that has been changed three times has gained three versions from those changes, and the later changes do not rewrite the earlier entries. Once a version has been written, redaction is the only thing that can alter it.

Ownership explains how long versions last. A version belongs to the memory store, so deleting a memory leaves that memory's versions in place. Each version is kept for at least the version retention period, counted from when it was written. That guarantee has one exception: it does not apply if the memory store itself is deleted.

Redaction has its own beta endpoint, named Redact a Memory Version:

```
POST /v1/memory_stores/{memory_store_id}/memory_versions/{memory_version_id}/redact
```

The path names a store and a version, which matches the ownership rule, and it contains no memory ID. The call targets a single version and returns a `BetaManagedAgentsMemoryVersion` object. A developer who has deleted a memory and also wants to change one of its remaining history entries needs this endpoint, because the deletion did not remove those entries and no other operation modifies them.